While Claude analyzes a position, a chess-coaching site displays its reasoning as a ticker so players know something is happening. The site calls Claude through LiteLLM. On Claude Sonnet 5.6, the ticker sits empty and then fills all at once, and some deep positions end in a timeout.

Both symptoms come from the timing of thinking summaries, the condensed accounts of Claude's reasoning. On Claude Sonnet 5.6, each summary arrives only after the reasoning ends, so a streamed summary can't act as a live progress indicator.

For the ticker, show progress another way or replace the summaries with thinking titles, which are in beta. The timeouts need separate attention: with LiteLLM, or any client that waits for text, take steps to avoid timeouts while Claude Sonnet 5.6 thinks.